**We put the current time on the first line of our shopping agent's system prompt. It's only a few tokens, so it shouldn't hurt caching, right?**

It hurts a great deal. Prompt caching stops at the first byte that differs from an earlier request, so a changing value at the top breaks the cache on every request, and it does so silently. The authors of Anthropic's September 2, 2026 commerce agents guide call a timestamp or the current page in that position the most common mistake they see. Volatile content like this belongs at the very end of the request. Place it in a tagged block in the newest user turn or, on models that support mid-conversation system messages, in a system-role message appended to the messages array.